June 2021 is the version of the EU SCCs, one of the mechanisms for transferring personal data outside the EEA, that a Data Processing Agreement should use where SCCs apply; older SCCs make the transfer mechanism invalid. The agreement must also select the right SCC module from C2P, C2C, P2P and P2C, and it must identify its mechanism in the first place, whether SCCs, an adequacy decision, BCRs or another valid one. These checks come from the DPA checklist in the compliance-check skill of Anthropic's legal plugin, which says to verify current requirements with authoritative sources.